**Q: Evaluating coding agent vendors next week. What should I ask?**

Anthropic's enterprise guide to securing coding agents, dated November 23, 2026, gives leaders six questions for verifying that a coding agent is enterprise ready:

1. Does the model refuse when it should?
2. Are actions automatically inspected outside the model before they run?
3. Is blast radius bounded by the environment?
4. Can policy be locked centrally?
5. Is the code the agent writes secure?
6. Can you reconstruct an incident?

For each question, the guide explains why it matters and contrasts a good vendor answer with a weak one. On the third question, for example, the reason given is that the environment bounds an incident's severity and therefore its risk.